**The same scripts fit in memory once and fail later**

A set of scripts that ran without trouble can, on another occasion, see some members ended, their open calls closed, and an error sent to the agent. Heavy memory use by other threads or sessions can lower the ceiling. The total includes every open script in the thread along with its data and open calls, and the server may end a script other than the one that went over. This is the memory limit of async tools (beta) in Claude Managed Agents.